canva-creator is a skill in Anthropic's small-business plugin, kept in the anthropics/knowledge-work-plugins GitHub repository at `small-business/skills/canva-creator/SKILL.md`. It takes a content brief that the business owner has already approved and executes the campaign end-to-end. The work covers four things: building the posting calendar, generating Canva designs for social posts, drafting caption and email copy, and staging social sends in HubSpot. The skill requires explicit owner approval at every step.